Claude Desktop on third-party (3P) is the deployment mode of Claude Desktop that sends model inference through a provider the organization configures. For everyday work it includes Chat, the Claude tab, Projects, Artifacts, Design and Slides, Memory, scheduled tasks, code execution for analysis, and file access, upload and export. Global languages and Auto mode in the Claude tab are also included. Some of these features have limits or need setup.